**One edit, repeated failures**

Changing turn 3 of a ten-turn conversation with Claude Fable 5.1 or Sonnet 5.5 affects more than the next piece of reasoning. All `thinking` blocks that follow turn 3 become invalid, because each was recorded against a history that included the original turn. If the application keeps resending those blocks, the Claude API rejects the match each time, request after request. A block in this condition is called stale, and the rule that produces it is preserved thinking, under which these models' reasoning stays tied to its originating conversation.